Traffic from Claude Desktop on third-party (3P) to `bedrock-mantle.<region>.api.aws` is model inference, so a perimeter firewall must let it through for devices that depend on it. The destination changes when an admin sets `inferenceBedrockBaseUrl`, in which case inference goes to the host named in that URL. This applies to deployments whose configured provider is Amazon Bedrock Mantle.